**Learning outcomes of "AI Fluency for Scientists (beta)"**

The Claude Academy course "AI Fluency for Scientists (beta)" lists three abilities that learners should have by the end:

- Getting help with the analysis of sensitive data without sharing the data itself.
- Asking for answers that can be checked, with the code, assumptions and sources shown.
- Handing off a whole workflow and testing whether the result can be trusted.